**Review comments: the answer key for a report-extraction eval**

This review covers a change that adds the answer key for an eval comparing Claude models. The eval is modeled on the fictional Meridian example in Claude Academy's Introduction to Evals course, where a prompt extracts `project_id`, `schedule_status`, and `top_risk` from monthly project reports.

**1. Some reports have no expected answer yet.** A report alone is only an input. It becomes a case once it is paired with the answer you expect. Every model runs the prompt on every input, and the score comes from grading every case, so each report needs its answers.

**2. The expected answers were copied from a model run.** Please redo these. A labeled set is a set of cases whose expected answers a person has written down. Write each one yourself, from the report, before any model runs. The code grader compares the models' answers against these values.

**3. The answers are spread over many files.** Consider Meridian's layout: one file, `golden.json`, with one record per case. Each record holds the case's id, its category, and the expected answer for each field.

**4. The records have no category.** Meridian uses `typical`, `multi_project`, and `missing_risk`, the last for reports with no risk section.

**5. Reports without a risk use a placeholder sentence.** The draft has this value:

```json
"top_risk": "No risk stated"
```

The expected answer should be JSON's empty value:

```json
"top_risk": null
```

A `top_risk` sentence normally goes to the LLM judge, a second model that decides whether an answer is right. A `null` can be checked by code with an exact match.